Pulling a usage report on Claude Models on Google Cloud (Anthropic managed) involves no Admin API key. The caller presents Google Cloud credentials and sends the request through the organization-level base URL to `/v1/organizations/usage_report/messages`, the usage endpoint of the legacy Usage and Cost API. Exactly one predefined IAM role permits this request, and its name is `roles/claude.admin`.